A trademark prosecutor finished onboarding her AI plugin on Monday. Opening a new session on Tuesday, she wonders whether she will face the same round of questions every morning.

She should not. In the ip-legal plugin of Anthropic's claude-for-legal repository, the cold-start-interview skill tells Claude: "Don't run this interview on every session. Check the plugin config first. If it's populated, you're done." The config is her practice profile at `~/.claude/plugins/config/claude-for-legal/ip-legal/CLAUDE.md`.

The interview is meant for a first install, when that file is missing or still contains markers such as `[PLACEHOLDER]` or `[Your Company Name]`. If she invokes it on a populated file without `--redo`, the skill has Claude say that she looks already set up and ask whether she wants to re-run it, with a diff shown before overwriting. Passing `--redo` requests the re-interview deliberately.